Several untested boxes remain on the grid for a car dealership's trade-in description writer, and the developer feels obliged to fill them all before choosing a cheaper Claude API configuration.

The model × effort cost search does not require a full grid. It ends when two conditions hold. No unprobed cell, one model tier at one effort level, is projected to cost less than c*, the cost of the incumbent, which is the cell most recently promoted for clearing the quality floor. The extension trigger must also be quiet. That trigger calls for probing the above-grid tier's low-effort cell when the top row's low cell failed and the row's passing cells price near that tier. If the dealership's remaining cells all project at or above c* and the trigger has not fired, the incumbent is the answer.